**`eager_input_streaming` is `true` on my strict tool, yet the Claude API delivered the whole input in one lump at the end. Did the setting fail?**

Not necessarily. The `eager_input_streaming` field enables fine-grained tool streaming, which normally sends input fragments from the moment Claude starts a parameter. Strict tools are an exception to that pattern: their input can come in larger parts, or all at once when the call ends, and this holds even while fine-grained streaming is on.

Write your client so that it handles a single late delivery as well as many fragments, and do not count on steady incremental output from a strict tool. Execute the tool only when the response's stop reason is `tool_use`.